**Q: Rust, Managed Agents: where do I import the param types from?**

**A:** From the module named after the resource you're calling. The Anthropic Rust SDK exposes Managed Agents (beta) methods under `client.beta()`, and the matching types are grouped by resource under `anthropic::types::beta`:

- `client.beta().vaults()` uses `anthropic::types::beta::vaults`
- `client.beta().agents()` uses `anthropic::types::beta::agents`
- `client.beta().environments()` uses `anthropic::types::beta::environments`

For example:

```rust
use anthropic::types::beta::agents::AgentCreateParams;
use anthropic::types::beta::environments::EnvironmentCreateParams;
```

Start with the method you want to call, take its resource name, and look in that module. For a type whose exact name you don't know, check the crate's source code instead of guessing at it.